**From two medians to an enrollment target**

Two median times, one for control and one for treatment, yield the hazard ratio used to size a trial whose primary outcome is the time until an event. The groups are compared with the log-rank test. The protocol records how many months accrual and follow-up each last, how many events are required, how many participants each arm needs, and the total to enroll. These items make up the time-to-event template, used where applicable, in protocol Section 9.2 of the clinical-trial-protocol skill in Anthropic's anthropics/life-sciences repository.